# Timeline: The Numbers in a payroll-prep Run, from Totals to Ledger

In Anthropic's small-business plugin (repository anthropics/knowledge-work-plugins), the payroll-prep skill moves a payroll's figures through several stages. This timeline follows the numbers.

**Totaling (Step 3).** Claude works out regular, overtime, double time, PTO, holiday and unpaid time, starting with individuals, rolling up to crews and ending with the full run.

**Presentation (Step 5).** After anomalies are flagged, the owner sees a run sheet. It goes person by person, listing hours by type and gross pay, with each flag placed beside the person it concerns. Totals come next: total hours, total gross, employer taxes and contributions if available, total cash needed and the pay date. Claude also compares the run with the prior period and explains any move over 10%. The skill's example is a payroll that jumped USD 4,000, which has a reason the owner should hear from the skill before finding it in the bank balance. Where cash data exists, Claude says whether the run clears. Where it does not, Claude says that plainly.

**Approval (Step 7).** Once flags have been reviewed, Claude states the headcount, total hours, total gross, total cash leaving the account, pay date and count of flags left open, and then asks. Staging waits for an explicit yes. A request to skip this gate gets one brief answer: it stays, because a wrong run cannot be reversed once direct deposit lands.

**Books (Step 8).** Following the owner's submission, Claude posts gross wages, employer taxes and any job-allocated labor as a journal entry. The amounts must match what actually ran, which differs from the proposal whenever the owner edited something at the last step. A ledger connector that cannot write journals means the balanced entry goes to the owner or bookkeeper for keying.